# How the retention bucket shapes Enterprise Frontier Safeguards on Amazon Bedrock

Enterprise Frontier Safeguards (EFS) keeps retained prompts and responses in storage that the customer controls. When a platform, meaning a company that serves Claude to its own end customers through Amazon Bedrock, offers EFS, that storage is an S3 bucket paired with a KMS key. Either the platform or the end customer can hold the pair, and the holder also reviews Safety Cases.

**Placement.** The bucket and key belong in the Region where the end customer's Bedrock project will be created. The account matters too. A platform that holds the bucket should keep it in the AWS account that makes the requests, because a bucket in a different account can receive transcripts that are missing the platform's system prompt and tool definitions. An end customer who holds the bucket receives transcripts without those two parts, so the platform should keep that customer's user content out of the system prompt, where their reviewers would not see it.

**Policies.** Both the bucket policy and the key policy set `aws:SourceAccount` to the platform's AWS account ID. This holds even when the bucket and key sit in the end customer's account; the end customer's own ID is the wrong value.

**Visibility.** S3 event notifications on `review-cases/` and `review-notices/` make sure that no Safety Case goes unnoticed.

**Settings to leave off.** Two bucket settings break delivery: an Object Lock default retention, and a bucket policy that denies uploads arriving without an encryption header. AWS accepts a bucket with either one, so acceptance is no sign that the bucket works. Deliveries to it fail.